`user_actor` and `api_actor` are the two forms that the `actor` field takes in the Claude Code Analytics API, an Admin API for Claude Code usage. A `user_actor` represents a user and carries `email_address`. An `api_actor` represents activity performed with an API key and carries `api_key_name`. A record for a user identifies that person like this:

```json
"actor": {
  "type": "user_actor",
  "email_address": "developer@example.com"
}
```